A model that finds a valid but unexpected solution gets marked wrong when an eval's grader insists on one exact sequence of tool calls, one phrasing or one intermediate step. The preferred design confirms two things, that the final answer is right and that it is appropriately grounded, and leaves the rest of the trajectory open. The eval-audit-and-sweep skill from Anthropic's "Picking the Right Model" workshop states this in its `audit.md` checklist under the heading "Grades outcomes, not paths."